**I DM with Claude Tag a lot. If I disconnect my Claude account in Slack, that wipes whatever it noted about our chats, doesn't it?**

Disconnecting your own Claude account in Slack doesn't delete those notes. Claude Tag keeps separate notes for each one-to-one direct-message conversation, and they are stored with the Slack workspace rather than with your Claude account. They are deleted when an Owner disconnects the workspace.

These direct-message notes stay separate from the other memory Claude Tag keeps in the workspace: channel notes, which hold what applies to one channel, and workspace notes, which hold what applies across the workspace. A group DM is a different case, with its own notes that Claude reads and saves only in that group DM.